The most recent reliable knowledge cutoff in the current Claude lineup is October 2026, shared by Claude Opus 5.6 ($4 input and $20 output per million tokens) and Claude Sonnet 5.6 ($2 and $10). June 2026 is the cutoff for the two models at the ends of the price range. The highest base price, $8 input and $40 output, belongs to Claude Fable 5.2. The lowest, starting from $0.10 input and $0.50 output, belongs to Claude Haiku 5.5.